Lucía wants a model to review each item in her bookkeeping test set, one call per item, and needs verdicts that she can count.

Anthropic's eval-audit-and-sweep skill (anthropics/cwc-workshops repository) supplies a per-task auditor prompt whose field names are adapted to the eval's schema. It takes the task prompt, the reference answer and a description of the grader, and says: "Be conservative, only flag when you are reasonably confident." Seven flags each get a yes/no and, if yes, a one-line reason: `ambiguous`, `gold_suspect`, `answerable_from_memory`, `grader_too_strict`, `grader_too_lenient`, `trivially_cheatable` and `other`. The inputs and the closing instruction read:

```
TASK PROMPT:
{prompt}

REFERENCE ANSWER:
{gold}

GRADER BEHAVIOUR:
{grader_description}
```

```
Return JSON: {"task_id": "...", "flags": {"ambiguous": {"flagged": bool, "reason": "..."}, ...}, "overall": "ok" | "review" | "broken"}
```

The structured verdicts can then be aggregated and clustered by flag type.